**Zoom Video SDK JWT payload**

The Video SDK JWT payload in the Zoom plugin for Claude's example token endpoint for the Zoom Video SDK UI Toolkit has six fields. `app_key` is read from `process.env.ZOOM_VIDEO_SDK_KEY`, `role_type` carries the role, `tpc` holds the session name, and `version` is 1. `iat` is the current time in seconds, and `exp` is that time plus 7200 seconds.

```typescript
const payload = {
  app_key: process.env.ZOOM_VIDEO_SDK_KEY,
  role_type: role, // 0 = participant, 1 = host
  tpc: sessionName,
  version: 1,
  iat: Math.floor(Date.now() / 1000),
  exp: Math.floor(Date.now() / 1000) + 7200 // 2 hours
};
```